**Q: My Blender scene has been through so many revisions that half the names are defaults and the other half are lies. Can Claude sort that out?**

Yes, tidying scene naming is a good job for the Blender connector in Claude Desktop. Claude can look at the open scene and rename data blocks, such as objects, collections and materials, so each name matches what it contains. It can also flag names that mislead. A prompt like this works:

"Look at the open scene and rename the data blocks so each name matches what it contains. Flag any names that are misleading, like a collection called "rocks" that only contains pebble meshes."

The new names apply to your Blender session and are written to disk when you save.